**What to look for on an incoming request from Anthropic**

A request lands on your server claiming that a customer-managed encryption key works again (`external_key.recovered`). Don't act on it yet. A delivery from organization webhooks (Claude API, beta) always carries `webhook-id`, `webhook-timestamp`, and `webhook-signature` headers, and the signature has to be verified first. Use the signing secret that belongs to the receiving endpoint. You aren't tied to one tool for this: deliveries conform to the Standard Webhooks specification, so whichever library implements it will do.